**Q: I'm setting up alerts for our Claude Fable 5.2 launch. What signal tells me our code edited conversation history it shouldn't have?**

That depends on the `prefix_mismatch_behavior` you choose. A prefix mismatch happens when a `thinking` block is sent back after the `system` prompt, `tools` or messages before it changed.

With `"error"`, the default, the request fails, so alert on the 400 errors. Retrying the same body won't clear them. With `"drop_block"`, which needs the `thinking-binding-controls-2026-08-01` beta header, the request continues without the affected blocks, so monitor the `input_transformations` entries and look for `prefix_binding_mismatch`. Use `"drop_block"` only as a stopgap while you fix the edits, since dropping blocks can raise output tokens.